**Where the milliseconds go: four Inference hooks deliveries**

Suppose a Claude Enterprise organization leaves both Inference hooks timeouts at their defaults. Its AI security server, the HTTPS service that returns allow or deny verdicts, then has 5,000ms for a prompt or a tool call frame and 10,000ms for a file frame, the latter set by **File verdict timeout (ms)**. An administrator can set either one between 1 and 10,000ms.

*Delivery 1: a slow scan.* Connecting, the TLS handshake and sending the request use 400ms, and the scanner needs 4,800ms. The clock covers connection, handshake, request and response, so the total of 5,200ms is a timeout even though the scan alone was under the limit.

*Delivery 2: a failed connection.* The first attempt fails after 2,000ms. Anthropic waits 100ms and tries once more, sending the same `webhook-id` and the same signature. The second attempt gets no fresh budget, so at most 3,000ms of the original 5,000ms remain. There is no third attempt.

*Delivery 3: an HTTP 503.* The server has responded, and an exchange with a response is never retried. Only a failed connection attempt earns the retry.

*Delivery 4: a large file on a slow link.* Transmitting the frame counts against the file timeout, so the 10,000ms can run out before the scanner has the whole frame.

Deliveries 1, 3 and 4 end as webhook failures, and so does delivery 2 if the retry can't connect either. The same category includes redirects and response bodies that are unparseable or oversized. None of these outcomes is a deny. The organization's failure handling setting chooses between blocking the request or file and letting it proceed without inspection.